Starting a session in Claude Managed Agents requires an ID for something that already exists: a stored configuration that is kept in versions and reused across runs. That stored configuration is the agent object. It is made once, up front, and each new session cites its ID. A developer who tries to begin with a session has skipped the prerequisite step, since every flow in Managed Agents opens with agent creation.